One morning a freelance translator on a Max plan notices that the two choices at the bottom of her message box are gone, and she wonders whether she has lost the ability to delegate whole jobs to Claude. She hasn't. When the message box no longer shows "Chat" and "Cowork" options, the account has the new Claude experience, which combines chat and Claude Cowork, the task-running side of Claude. Nothing needs to be selected: she describes the task in any conversation, and Claude takes it from there.

The new experience is available on Pro, Max, and Ultra plans. A colleague at an agency on a Team or Enterprise plan gets it only where "Chat and Cowork unified" is turned on, so his screen and the steps he follows may look different from hers.